A developer working in a cloud account on AWS, Google Cloud or Microsoft Foundry may want Claude Mythos Preview to reason against a set number of tokens. None of those routes covers it: both Amazon Bedrock offerings, Claude Platform on AWS, both Google Cloud offerings and both Foundry hostings leave that model off their extended thinking lists. Extended thinking is the legacy setting that pairs `thinking.type: "enabled"` with `budget_tokens`. For this model, the place to send such a request is the Messages API on the Claude API.